**One teammate deploys our Claude Platform MCP tunnel with Helm and talks about a "setup Job". Another uses Compose and says "setup service". Are they describing different tools?**

They mean the same thing: the setup component, which is the `setup` binary shipped inside the `mcp-proxy` image. Helm deploys it as the setup Job, a pre-install hook. Compose deploys it as the `setup` service, a profile. You may also hear setup hook, setup binary or setup CLI.

Under programmatic access, the mode where credentials are provisioned automatically, it runs alongside the tunnel stack (the proxy and cloudflared containers). It also provides `renew-cert`. With manual provisioning, no setup component runs. MCP tunnels on Claude Platform remain in research preview.